# Test plan: citation fixtures for a Claude API client written in C#

**Scope.** A support tool built on the Anthropic C# SDK gives Claude reference material and displays the passages cited. This plan defines what the request builder and the display code must do for three kinds of material.

**Case 1: plain text document.** The builder produces a user message whose `List<ContentBlockParam>` starts with a `DocumentBlockParam` and ends with the question as a `TextBlockParam`. The document has a `PlainTextSource`, a `Title` and citations switched on.

```csharp
var documentContent = new List<ContentBlockParam>
{
    new DocumentBlockParam
    {
        Source = new PlainTextSource("The grass is green. The sky is blue."),
        Title = "My Document",
        Citations = new CitationsConfigParam { Enabled = true },
    },
    new TextBlockParam { Text = "What color is the grass?" },
};
```

**Case 2: several documents.** Citations are turned on for each document separately. The test supplies two documents and checks that the builder set `new CitationsConfigParam { Enabled = true }` on both.

**Case 3: search result.** A retrieved snippet is sent as a `SearchResultBlockParam`, placed in the very list that holds the message's other blocks. The test checks all four properties:

```csharp
var searchContent = new List<ContentBlockParam>
{
    new SearchResultBlockParam
    {
        Source = "https://docs.example.com/api",
        Title = "API Reference",
        Content = [new() { Text = "Rate limit: 1000 requests per hour." }],
        Citations = new() { Enabled = true },
    },
    new TextBlockParam { Text = "What is the rate limit?" },
};
```

**Case 4: custom content document.** Citations to this kind of document have the type `CitationContentBlockLocation`. The display code must show `CitedText` together with the block range given by `StartBlockIndex` and `EndBlockIndex`, and must label that range as blocks, not as characters or pages.